Exit code 0, completion within 30 seconds, and a JSON object of string header values on stdout are what Claude Code expects from the script that supplies its telemetry export headers. When the script falls short, `/status` shows what went wrong, for example `exited 1: token service unreachable`. A script deployed through an organization's managed settings is fixed by the people who maintain them. The script in question is `otelHeadersHelper`, and the warning it triggers is `otelHeadersHelper failed`.